# Troubleshooting: the `caller` field shows a different code execution version

**Applies to:** Claude API requests that use programmatic tool calling, in which code running in the code execution sandbox calls the request's tools.

**Symptom.** The request declares the code execution tool as `code_execution_20260521`, but the `caller` field on returned `tool_use` blocks is tagged `code_execution_20260120`. Application logic that looks for the newer string never matches.

**Cause.** This is the expected behavior. The `caller` field identifies which caller invoked a tool, and calls from code execution always carry the tag `code_execution_20260120`, whichever version the request declared.

**Fix.** Match on `code_execution_20260120` when detecting calls that came from the sandbox. The tag doesn't reveal the declared version, so read that from the request's own configuration.

**What doesn't need changing.** A developer might suspect that the tool's `allowed_callers` array is out of date:

```json
"allowed_callers": ["direct", "code_execution_20260120"]
```

The array is valid as written. Its `"code_execution_20260120"` value admits code from a sandbox of that version or later. The API also accepts `"code_execution_20260521"` in the array and treats the two strings as interchangeable, so a request with either code execution version satisfies a tool that lists either one. Swapping the string leaves the response tag unchanged.

**A related check.** The `"direct"` value lets the model call the tool itself in a `tool_use` block, and it is the default when `allowed_callers` is missing. If sandbox code is meant to call a tool that has no `allowed_callers` property, add a code execution value to that tool's definition.